For two days Viktor has been comparing consecutive requests from his tutoring chatbot by hand, hunting for whatever stops Claude's prompt cache from reusing the start of the conversation.

The Claude Messages API can do the comparison for him. When a request supplies `diagnostics`, the response field `diagnostics.cache_miss_reason` explains why the prompt cache could not fully reuse the prefix from the earlier request identified by `diagnostics.previous_message_id`. Its `type` names the reason, such as `system_changed` or `tools_changed`.

One trap: a null `cache_miss_reason` inside a non-null `diagnostics` does not mean all is well. It means diagnosis is still pending, because the response was serialized before the background comparison completed. Viktor's Python logger reads the parsed response `message` accordingly:

```python
diag = message["diagnostics"]
if diag is not None:
    reason = diag["cache_miss_reason"]
    if reason is None:
        print("diagnosis pending")
    else:
        print("cache miss:", reason["type"])
```